# Reading turn state from results in the TypeScript Agent SDK

The Claude Agent SDK for TypeScript (`@anthropic-ai/claude-agent-sdk`) runs Claude Code and reports the outcome of a turn as an `SDKResultMessage`. Two of its fields describe where the turn sits in the session: `resume_reason` looks back, and `queued_turn_count` looks ahead.

## Looking back with `resume_reason`

A restart can interrupt a turn. Under `CLAUDE_CODE_RESUME_INTERRUPTED_TURN`, Claude Code continues the interrupted turn and marks the continuation with `resume_reason`, a short lowercase token such as `interrupted_turn`. The mark lets an application separate the continued turn's reply and result from those of the attempt that was cut off. It requires Agent SDK v0.3.268 or later.

The field appears on two kinds of frame. The first is the continued turn's result, on both the success and error arms, whether or not that result carries `user_message_uuid` (the echoed `uuid` of the message the turn answers). The second is the continued turn's reply frames, limited to those that carry `user_message_uuid`.

## Looking ahead with `queued_turn_count`

From Agent SDK v0.3.242, `queued_turn_count` gives the number of messages you sent with `origin: { kind: "human" }` that were still waiting in the command queue at the moment Claude Code produced the result.

Two readings need care:

* **A value of `0`** doesn't rule out another turn. Messages sent without that `origin` are left out of the count, and so are task notifications.
* **A missing field** is a different case from zero. The final result Claude Code emits after a crash or a fatal startup error omits `queued_turn_count`, and that result may carry zeroed totals.